**Q: We have no plans to use Enterprise Frontier Safeguards ourselves, so we never applied for it. Can we skip it and still offer customers the ZDR application?**

A: No. To let your end customers apply to Anthropic for zero data retention (ZDR) on Covered Models, Anthropic must approve your company for Enterprise Frontier Safeguards, and a company without that approval has to apply for it. The requirement is lighter than it may sound, because only the approval matters. You don't have to set Enterprise Frontier Safeguards up on Claude Platform. The approval also doesn't gate the terms: your admin can accept the Platform Zero Data Retention terms in the Verification Portal while approval is still outstanding. Separate your traffic into workspaces before accepting, unless you use only a model for which Anthropic gave you a later date.